**Q: We deliberately withheld `DeleteSession` from a role on Claude Platform on AWS. Does that stop it from removing resources from a Managed Agents session?**

It doesn't, if the role has `UpdateSession`. Removing a session resource with `DELETE /v1/sessions/{id}/resources/{id}` is authorized by `UpdateSession`, and `DeleteSession` plays no part in it. `DeleteSession` maps to `DELETE /v1/sessions/{id}`, the call on the session as a whole.

The same `UpdateSession` IAM action also covers the two write routes, `POST /v1/sessions/{id}/resources` and `POST /v1/sessions/{id}/resources/{id}`. To let a role view resources without changing them, grant `GetSession` and leave out `UpdateSession`. `GetSession` authorizes `GET /v1/sessions/{id}/resources` for the list and `GET /v1/sessions/{id}/resources/{id}` for a single resource.